**Who decides when an MCP notification is sent**

The timing of a change notification in the Model Context Protocol (MCP) rests with the server. A client chooses the event types it wants by sending a `subscriptions/listen` request (protocol version 2026-07-28), and from then on the server determines the moment to notify. Its trigger is an internal state change, such as new functionality becoming available or a tool becoming temporarily unavailable. Because state changes on the server prompt the messages, MCP describes its notifications as event-driven.